**Architecture decision record: bucket and key for an Enterprise Frontier Safeguards workspace**

**Context.** We are enabling Enterprise Frontier Safeguards (EFS), a beta feature, for one workspace on Claude Platform on AWS. We signed up from our applications AWS account, while our storage team runs its buckets in a separate AWS account.

**Decision 1: the bucket goes in the storage team's account.** EFS can't be used without our own bucket, and the bucket may be created in a different AWS account from the sign-up one. The Claude Console's **Connect storage** dialog prefills **AWS account ID** with the sign-up account's ID, so we overwrite it with the storage account's ID. The workspace can use the bucket only after **Test setup** passes.

*Consequence.* As soon as a workspace uses the bucket, it is tied to our Anthropic organization, and its storage destination can't be deleted. We treat that tie as permanent.

**Decision 2: we do not attach our own key at this time.** A customer-managed key is optional, and a workspace without one uses an Anthropic-managed key. Attaching a key under **Encryption key** is permanent and turns off some features, and we have not finished reading the limitations of customer-managed keys.

*Procedure for any workspace where we choose our own key.*

1. Create the workspace, since the sample key policy needs its compartment ID.
2. Create the customer-managed key in AWS KMS, in the region of that workspace.
3. Register the key with Anthropic under **Encryption keys**, on the Data retention page with **Organization** selected.
4. Select the key under the workspace's **Encryption key** setting. It can be selected only once it is created and registered, and saving attaches it permanently.